Counting the words in a prompt does not tell you how many units Claude will process. The reason is that a language model's smallest unit is sometimes a word but can also be something shorter: a subword, a character, or, where Unicode is involved, even a byte. The term for such a unit is token. To learn the exact number for a given text, use token counting with the Claude model you plan to use.